The SEO Optimize Listing for Etsy plugin, listed in the Claude marketplace, is not limited to a single item. It can optimize one Etsy listing for search or work through a whole group of listings. Its marketplace listing tells the seller, "You approve every change."